**Letting an agent fetch its own context**

A prompt alone is not enough for an agent, Anthropic argued on September 29, 2025; the agent has to be able to retrieve and update context for itself. The file system holds information that could be pulled in, so how folders and files are arranged counts as context engineering. Faced with a large log or a user's upload, Claude picks a way to load it with bash scripts such as `grep` and `tail`, according to Anthropic. In its guidance for the Claude Agent SDK, Anthropic covers this under the name agentic search.